**Where does the `ttl` for advisor caching go in Python?**

*New to this. I was hunting for an argument on `client.beta.messages.create()`.*

It belongs inside the tool definition, in a `caching` object:

```python
tools = [
    {
        "type": "advisor_20260301",
        "name": "advisor",
        "model": "claude-opus-5-6",
        "caching": {"type": "ephemeral", "ttl": "5m"},
    }
]
```

Pass `tools=tools` along with `betas=["advisor-tool-2026-03-01"]`, since the advisor tool is in beta. This turns on prompt caching for the advisor model's own transcript across calls within the same conversation. Each call writes a cache entry, and the following call reads up to that point and pays only for the newly appended segment. It breaks even at roughly three advisor calls, and it should stay unchanged throughout the conversation.